After Tomás published a new path for the SSH program from his company's bootstrap server, the server that returns configuration to Claude Desktop on 3P, some engineers reported that nothing had changed.

The key involved, `sshClientPath`, requires consent. A value delivered by a bootstrap server applies only after the user approves it, unless machine-scoped device management set that server's address. The `trustBootstrapDelivery` key overrides that default. A value set in an MDM (device management) profile, the local configuration file or the Enterprise Admin Console needs no approval.

Moving the key into the MDM profile would not solve his problem. Where a bootstrap server or the Admin Console delivers configuration, `sshClientPath` must be set there too, because the MDM profile's value alone has no effect. Tomás keeps it on the server and has machine-scoped device management set the server's address.